A screenwriting app is getting a live view of scenes as Claude writes them into a tool. During code review, a curious teammate leaves a comment on the one-line change: does sending tool arguments unbuffered take a request out of zero data retention eligibility?

The change sets `eager_input_streaming` to `true` on the `write_scene` tool, which, with streaming enabled on the request, turns on fine-grained tool streaming on Claude Platform. Requests that use this feature are eligible for zero data retention (ZDR). One caveat belongs in the answer: restrictions apply to Covered Models, so eligibility should not be quoted as unconditional across every model that supports the feature.

The reviewer can also note the feature's technical cost. Input arrives without server-side JSON validation, so the app may receive partial or invalid JSON.